**The `Anthropic\Messages` imports for raw schemas in the Claude PHP SDK**

`Anthropic\Messages\OutputConfig` and `Anthropic\Messages\JSONOutputFormat` are the two classes that a PHP script imports to send a raw JSON schema for structured outputs, which constrain Claude's response to that schema. They build the value of `outputConfig:`. The call to `$client->messages->create()` takes named arguments, and the multiword ones are camelCase: `maxTokens:` and `outputConfig:` sit next to `model:` and `messages:`.

```php
use Anthropic\Messages\OutputConfig;
use Anthropic\Messages\JSONOutputFormat;

// $schema is an associative array holding the JSON schema
$message = $client->messages->create(
    maxTokens: 1024,
    messages: [['role' => 'user', 'content' => 'Extract the name: John Smith wants a demo.']],
    model: 'claude-opus-5-6',
    outputConfig: OutputConfig::with(format: JSONOutputFormat::with(schema: $schema)),
);
```